Anton published a Claude Code plugin for his open-source framework. Its README ended with a block of configuration that users were told to copy into place after installing, and many bug reports came from people who had skipped that step.

Shipping the defaults inside the plugin is the better fit. As of Claude Code 2.1.49 (February 19, 2026), plugins could ship a `settings.json` file for default configuration. Anton included a `settings.json` with the plugin, so its default configuration travelled with it and did not depend on a manual paste. Because the capability arrived in 2.1.49, he replaced the copy-and-paste instructions with a note asking users to run `claude --version` and make sure they had that version or a later one.